**Case study: one refused `rm -rf` and the wrong lesson (Claude Managed Agents)**

A team ran a housekeeping agent that needed a shell and file reading, and nothing else from the prebuilt toolset. They set `"enabled": false` as the default and opted in to two tools, with `auto` as the permission policy so that the server would evaluate every call:

```json
{
  "tools": [
    {
      "type": "agent_toolset_20260401",
      "default_config": { "enabled": false, "permission_policy": { "type": "auto" } },
      "configs": [
        { "name": "bash", "enabled": true },
        { "name": "read", "enabled": true }
      ]
    }
  ]
}
```

During testing, an `agent.tool_use` event for `bash` arrived with the input `{"command": "rm -rf /workspace/reports"}`, a top-level `evaluated_permission` of `"deny"`, and this object:

```json
"evaluation": {
  "type": "auto",
  "evaluated_permission": { "type": "deny", "reason_code": "high_risk" }
}
```

The record was clear: the server had classed the command as high-risk and had refused to run it. One engineer concluded that a person would now hear about anything destructive before it happened.

The event does not support that conclusion. It documents the server's verdict on one call, and no human took part in it. Under `auto`, a call that the server determines to be safe is executed before anyone looks at it, and its consequences may not be reversible. A call waits for approval under `auto` only when the server reaches no determination and holds it, which appears as `"ask"` with `reason_code: "indeterminate"`.

Since the team required a person to approve shell commands in advance, they added `"permission_policy": { "type": "always_ask" }` to the `bash` entry in `configs` and left `read` on `auto`. From then on, `bash` events showed `evaluated_permission: "ask"` with `evaluation: {"type": "always_ask"}` and stayed paused for approval.